A subscription business using Stripe or Chargebee can get its monthly recurring revenue (MRR) from Claude with one command, along with the new, expansion, contraction and churned portions of MRR and its active subscriptions. The Windsor.ai for Finance plugin provides it:

```
/mrr-report
```